The `/ship` and `/steward` commands in Claude Code read `.claude/skills/steward/SKILL.md`, the same file that PR Steward uses. PR Steward is the Claude agent that works on GitHub pull requests, and that file, merged to the default branch, sets its behavior for everyone in a repository. One detail applies to the commands: during a watch, Claude follows the copy of the file in your checkout.